**Classic projects and what an upgrade does to their IDs**

A classic project bundles chats and has an ID that starts with `claude_proj_`. Upgrading it creates a project with a separate `chan_` ID, and the classic project's ID is kept. Reports from Claude Platform's Usage and Cost Analytics API (beta for reports by project, header `analytics-usage-cost-2026-08-24`) can therefore list the project under both. A `claude_project_ids` filter for an upgraded project needs one entry per ID:

```
claude_project_ids[]=claude_proj_...&claude_project_ids[]=chan_...
```